An equipment rental firm connected its fleet database to Claude some time ago and now wants to add a service-history server the same way. The new developer can't tell whether the existing setup is the early version or the current one.

The tunnel's page in claude.ai settles it. An existing MCP (Model Context Protocol) tunnel is a research preview tunnel if any one of these is true of its page:

- It shows a **Beta** badge.
- It shows **Beta token**.
- It has no **Connect tokens** section.

The firm's page has no badge, but it also lacks a **Connect tokens** section, and that alone marks it as a research preview tunnel. Before adding a route and a custom connector for the service-history server in Claude Enterprise, the developer should first read the guidance on upgrading from research preview.